Needing sample chats for a concert-ticketing assistant, an engineer exported the first few transcripts from last month's support queue. Some are curt, one ends unresolved, and none shows an agent declining a request or looking up an order.

Sample interactions in a Claude customer support prompt are there to guide responses, so they should be representative of the ideal customer interaction rather than of whatever the logs happen to contain. They can also include guardrails (limits on what the assistant says or does) and tool calls (moments when Claude signals the application to run a function). Anthropic's Python insurance chatbot for Claude Opus 5.6 shows both kinds: one sample declines commercial insurance, and another gathers details for a quoting tool. The engineer should rewrite the transcripts as the best possible exchanges, adding one that politely turns down an unavailable service and one that leads to an order lookup.